The Keel plugin for Claude follows a simple sequence, according to its Claude marketplace listing. The user connects Keel to Claude and describes a strategy for Hyperliquid crypto perpetual futures (perps). Claude then builds the strategy from Keel's strategy components, backtests it on real Hyperliquid history with fees and slippage included, and explains the results. A backtest is a run of a strategy over past market data.